**Q: Our ops engineer has Claude User and can do everything inside the workspace, but she also has to handle external keys and usage analytics. Does her role stretch that far?**

It doesn't. On Claude Models on Google Cloud (Anthropic managed), a permission is checked either on a workspace or on the Anthropic organization. `externalKeys.*` and `usageAnalytics.list` belong to the organization group, and `roles/claude.admin` (Claude Admin) is the only predefined role that includes that group. Her current role, `roles/claude.user`, covers all permissions on workspace resources, which is why `messages.create`, `messages.countTokens` and `environments.processWork` already work for her. Grant her `roles/claude.admin` on the Google Cloud project. Colleagues who only need those workspace permissions can stay on Claude User.